Skipping up-front thinking on Claude Sonnet 5.5 comes with two limits. The effort level, which controls token spending, must be `low`, `medium` or `high`, because `xhigh` and `max` produce a 400 error. The level must also stay fixed, because a per-message `output_config.effort` with a different value produces a 400 error too. Requests that need the top levels or per-turn changes should use adaptive thinking, which is the default. Within those limits, send `thinking: {"type": "between_tools"}` in the Messages API request and not the `"disabled"` type.